**Why a merged prompt edit does not reach the running agent**

A developer who edits a prompt and merges it to `main` will find the running agent unchanged. The agent's prompts live inside its Docker image, under `/app/prompts/`, so new text arrives only after that image is rebuilt and pushed. The cause, according to CLAUDE.md in Anthropic's `riv2025-long-horizon-coding-agent-demo` (the archived, unmaintained AWS re:Invent 2025 demo), is this Dockerfile instruction:

```dockerfile
COPY prompts/ ./prompts/
```